# Troubleshooting: the agent can edit a file but cannot run a script on it

**Applies to:** Claude Desktop on third-party (3P) on Windows.

**Symptom:** In an attached workspace folder, the agent opens and changes files normally with its file tools, yet a script or build against the same files fails. Shell commands run inside the sandbox VM, and they cannot reach the folder's drive.

**Cause 1: the network drive was missing when the sandbox started.** If the drive was unreachable at sandbox start, or the user mapped it later, only file tools work on it.

**Cause 2: the sandbox is older than the session.** A user may map a drive, begin a new session, and still see the failure. The sandbox can keep running from one session to the next, so a drive mapped while it is up stays limited to file tools until the sandbox next restarts.

**Cause 3: the folder sits below a DFS link.** An attached folder in that position is always limited to file tools. A sandbox restart does not give shell commands access to it.

**Cause 4: the folder is on a removable drive.** A folder on a USB stick or an SD card can be attached, and file tools work there. The sandbox does not mount removable drives, so shell commands have no way to reach them.

**Fix:** In all four cases, copy the relevant files to a local folder and run the script or build against the copy. For causes 1 and 2, shell access also becomes available once the sandbox starts with the drive already mapped and reachable.